**Following port 8080 through an MCP tunnel deployment**

One port number ties together the Docker Compose stack for MCP tunnels on Claude Platform (research preview).

It first appears in the config for `mcp-proxy`, the container that routes requests to your MCP servers. The manual install writes it like this:

```bash
cat > config/mcp-proxy.yaml <<EOF
listen_addr: ":8080"
log_level: info
tunnel_domain: ${TUNNEL_DOMAIN}
tls:
  cert_file: /data/tls.crt
  key_file: /data/tls.key
routes:
  echo: http://hello-mcp:9000
EOF
```

The programmatic-access example adds `shutdown_timeout: 30s`. Paths under `/data` are container paths: the host's `./data` is mounted there read-only, and the config itself is mounted read-only at `/etc/mcp-gateway/config.yaml`.

The number shows up again in the `cloudflared` service, which forwards incoming traffic to the proxy:

```yaml
command: tunnel --no-autoupdate run --url http://localhost:8080
network_mode: "service:mcp-proxy"
```

Here `localhost` reaches a different container, which works because the `network_mode` line puts cloudflared inside the proxy's network namespace. The `--url` flag names the forwarding target. A manual install pushes no ingress rules, so a cloudflared started without the flag has no route and answers every request with a 503.

What travels over that port explains the `tls:` block. The proxy serves plain WebSocket on `:8080`, and a TLS handshake, called inner TLS, runs inside the WebSocket stream using the certificate and key named in the config. Anthropic checks that handshake against the certificate authority (CA) registered in the Claude Console, so the tunnel needs a CA and server certificate of its own even though the `--url` value begins with `http://`.